The reg-gap-analysis skill in the ai-governance-legal plugin of Anthropic's claude-for-legal repository does not interpret ambiguous regulatory language authoritatively. It notes that the EU AI Act in particular has significant interpretive questions that are not yet resolved. When a regulation is genuinely ambiguous, the skill directs Claude to do three things: say so, state the conservative read, and flag the issue for outside counsel if it is material.